Priya runs operations at a logistics firm and has been asked to roll out Claude to the planning staff. She worries that buying it on a web page, without ever speaking to a salesperson, will get her a stripped-down version or a worse price per person.

Neither worry applies to the Claude Enterprise plan. It is sold in two ways: self-serve, which is bought directly online, and sales-assisted, which is arranged with Anthropic's Sales team. Both include the same features, and both carry the same seat pricing. What changes between them is how the organization purchases the plan, how it pays, and how it manages the plan. Priya can therefore choose on practical grounds, such as the seat minimum (20 for self-serve, 50 for sales-assisted), the payment methods her firm uses, and the currency it pays in.